The Package Tracking Watcher, a TypeScript listener in the Claude Agent SDK email agent demo, acts on an incoming email only when both a sender test and a subject test pass. Failing either one ends the handler without an alert.

```typescript
const from = email.from.toLowerCase();
const subject = email.subject.toLowerCase();

const isPackageEmail =
  from.includes("amazon.com") ||
  from.includes("fedex.com") ||
  from.includes("ups.com") ||
  from.includes("usps.com");

const hasTrackingKeywords =
  subject.includes("shipped") ||
  subject.includes("delivered") ||
  subject.includes("out for delivery") ||
  subject.includes("tracking");

if (!isPackageEmail || !hasTrackingKeywords) return;
```

Both values are lowercased first, so capitalization does not affect these tests.